Ingrid, a cloud administrator at a large manufacturer, tries to deploy the company's Claude Code sign-in service to Cloud Run. The deploy is rejected with `invoker_iam_disabled is not currently available`.

She is deploying Claude apps gateway with `--no-invoker-iam-check`, the flag that turns off Cloud Run's invoker IAM check so that the gateway's own sign-in can handle requests. The message means the constraint `constraints/run.managed.requireInvokerIam` is blocking that flag. Her first fallback is `--allow-unauthenticated`, which grants `allUsers` the `run.invoker` role, with `--ingress` still set to limit the service to the corporate network.

In Ingrid's organization, that attempt is blocked as well, by Domain Restricted Sharing via `constraints/iam.allowedPolicyMemberDomains`. When both flags are blocked, the answer is the Google Kubernetes Engine (GKE) track. It exposes the gateway at the network layer and needs no `allUsers` binding, so she plans a GKE deployment behind an internal Ingress.